**Q: We scan open-source packages rather than running apps. Has anyone found a way to confirm a bug in a package is real?**

One team scanning open-source packages did so by supplying an application of its own. As Anthropic recounts in its guide "Using LLMs to secure source code," the team built a verification step with three parts: scan the package, generate a proof of concept (PoC), then deploy a mock application that uses the package and triggers the PoC. Anthropic says this step helped to close the loop. The team summed up its view this way: "Validation is the biggest holdup and the PoC is the validation."